`LEARNINGS.md` is a file in the GitHub repository anthropics/riv2025-long-horizon-coding-agent-demo. It records the issues met and lessons learned while deploying the Long-Horizon Coding Agent, a system that builds full-stack applications from GitHub issues, from scratch to a new AWS account and GitHub repository. Account numbers, resource IDs and repo names appear only as placeholders such as `<ACCOUNT_ID>`, `<VPC_ID>` and `<GH_OWNER>/<GH_REPO>`, and the file is meant as a checklist when forking for a new deployment. The repository was built for the AWS re:Invent 2025 demo and is now archived and no longer maintained.